**Q: Our district uses a different AI tool, and I heard you need Claude to follow Anthropic's teacher training course. Are we locked out?**

You are not locked out. The examples in AI Fluency for pK-12 Train the Trainer, a Claude Academy course, use Claude.ai, but any AI tool will work. What the course recommends is that learners have access to some AI tool so they can do hands-on practice. The tool your district already uses meets that recommendation, so you can follow the Claude.ai examples and practice in the tool you have.